Midway through haggling over a machined manifold, a buyer sends an updated print with a new revision letter. The senior estimator would like to keep the hours already worked out and simply adjust the price.

The `quote-build` skill in Anthropic's Claude for Manufacturing plugin says no: "A drawing revision is not a counter." A counter is a customer's pushback on a quote, and a price counter is re-priced from the stored operation record because nothing about the part changed. A new drawing revision can change what every operation cuts.

For that reason the job goes back to `rfq-to-quote` step 7 for a new geometry estimate and a new Gate 3, and the hours are derived again. The skill says that pricing a new revision on the old revision's hours is the same mistake as pricing it on a superseded routing.